# Worked example: four Remote Control messages in one afternoon

Priya uses Claude Code Remote Control, which she runs with `claude remote-control` on her laptop.

Her first attempt picks a subfolder on claude.ai. Claude Code prints `Didn't start session <id>` followed by `(its folder was picked on claude.ai)`. The rule for this message is to follow any fix it names, and the same rule covers a session title that starts with `Couldn't start —` and mentions a picked folder. Hers names no fix, so she uses the fallback and starts a new session without picking a subfolder.

Next she changes a push notification setting and sees text containing `may not be saved to your account`. The wording leaves the outcome open, so she opens the Claude mobile app and looks at that setting to confirm whether the change was saved.

Later, in an app that is running another session, she switches from one Claude account to a second one. Remote Control ends with `Remote Control stopped — the app running this session is now signed in to a different Claude account`. Signing that app out would also have stopped it, with `Remote Control stopped — the app running this session is signed out of Claude`.

Her last message of the day is `Signed out of Claude — run /login, then /remote-control`. She runs the two commands in the stated order:

```text
/login
/remote-control
```

`Claude.ai login was rejected` calls for the same pair. Other sign-in failures, such as `OAuth token refresh failed — run /login to re-authenticate`, name only `/login`.